An MCP server definition is one object in the `mcp_servers` array of the beta MCP connector for Claude's Messages API, and it tells the API how to connect to a Model Context Protocol server.

```json
{
  "type": "url",
  "url": "https://example-server.modelcontextprotocol.io/sse",
  "name": "example-mcp",
  "authorization_token": "YOUR_TOKEN"
}
```

Of these four strings, only `authorization_token` may be omitted. The other three, `type`, `url` and `name`, are required, and `url` is the only value currently supported for `type`.